A veterinary-records app runs its jobs on a shared build machine whose shell profile has collected variables over the years, including a Bedrock bearer token from an earlier project. The developer adding a note-tidying agent wants to know what the environment should hold before the first request.

Claude Managed Agents on Amazon Bedrock (beta) asks for three things. Requests are signed with the credentials of an IAM role. `AWS_REGION` names a region where Claude Managed Agents is available. `AWS_BEARER_TOKEN_BEDROCK` is unset, so that the SDK client signs requests with the AWS credentials:

```bash
unset AWS_BEARER_TOKEN_BEDROCK
```

Removing the leftover token costs the agent nothing, since bearer tokens for Claude in Amazon Bedrock (`bedrock-mantle`) don't work with Claude Managed Agents anyway.